`BetaRBACGroup` is the object type returned by Create RBAC Group, the Claude API endpoint at `POST /v1/organizations/rbac_groups`. It describes the RBAC Group that the call created in the Claude Enterprise tenant. The endpoint is filed under the beta organization part of the Claude API reference, and its use is limited to Claude Enterprise organizations.